Consumers in Latin America who want to find a product, get a recommendation, complete a purchase or receive support can do so by chatting with an AI assistant in messaging apps such as WhatsApp. The conversation is natural and localized, adapted to the particular country and region where the person lives. That assistant is Zapia, and the company that launched it is BrainLogic, a startup building GenAI-first products for Latin Americans.